**New agent versions and what stays behind**

An agent update in Claude Managed Agents (beta) gives the agent a new version, and three things don't follow it: version pins (a specific version chosen when creating sessions), scheduled deployments, and other agents that list this agent. Move each one to the new version. Moving a listing agent means updating it, which gives it a new version too, so repeat the same check for its pins, its deployments, and any agents that list it.